**Not a pause button**

During a two-week winter break, a school-timetabling product wants no new agent work to start on its usual setup. A developer proposes freezing the setup now and switching it back on in January.

The freeze he has in mind is archiving an environment in Claude Managed Agents (beta), and it is the wrong tool for a temporary stop:

```http
POST /v1/environments/{environment_id}/archive
anthropic-beta: managed-agents-2026-04-01
```

An environment is the setup that sessions reference. ArchiveEnvironment makes it read-only. Sessions that already exist keep going, while new sessions can no longer reference it. No unarchive operation exists, because archived is the terminal state, so January's sessions would need a different environment. The call (`client.beta.environments.archive` in Python and TypeScript) fits an environment being retired for good. For the break, the app can simply stop creating sessions.